On a podcast hosting service, reviews drag because the coding agent, built on Claude Fable 5.1, also speeds up slow queries and patches old bugs it passes while adding a feature. The lead wants narrower changes but fears half-finished work.

A scope instruction handles both worries. Its opening and closing sentences read:

```text
If, while working or testing, you find a pre-existing bug, a performance concern, or behavior the task doesn't mention, don't fix, optimize or extend it in this change unless the requested behavior cannot work without it; report it as a follow-up in your summary.
```

```text
This is about extras only: implement every behavior the task asks for, completely.
```

Discoveries go into the summary as follow-ups, and a fix is allowed only when the requested behavior depends on it. With the complete instruction, which also covers ambiguity and tests, Claude Fable 5.1's unrequested additions and committed test code drop substantially, with no measurable change in task success.